Two assistants at a veterinary clinic software vendor run on Claude Haiku 4.5. One looks up appointment and product details, and the other patches the booking code. Both can ask a stronger model for a second opinion, yet the code patcher seldom does, and its fixes suffer.

That second opinion comes from the advisor tool (beta, type `advisor_20260301`, header `advisor-tool-2026-03-01`), in which a faster executor model consults a higher-intelligence advisor model mid-generation. As an executor, Claude Haiku 4.5 follows the default advisor guidance conservatively. For the lookup assistant, that low call rate is appropriate, so nothing needs to change. For the code patcher, it gives up quality, because on coding workloads an early consult is reliably worth its cost.

The change belongs on the coding side only: give that agent Anthropic's alternative system prompt block for Haiku executors that run predominantly coding or write-task workloads.